**What fills the `<ORGANIZATION_UUID>` placeholder?**

*New to this. The policy template for restricting our Claude KMS key to certain workspaces has two blanks. I understand the workspace one. What's the other, and can I drop it?*

Keep it and fill it with your Anthropic organization ID. The workspace-limited `AllowAnthropicCMEKCrypto` statement, used in AWS KMS key policies for Anthropic CMEK (customer-managed encryption keys), checks the organization as well as the workspace. The organization check looks like this:

```json
"StringEquals": {
  "kms:EncryptionContext:anthropic:org_uuid": ["<ORGANIZATION_UUID>"]
}
```

Its operator is `StringEquals`. The workspace check beside it in the same `Condition` block uses a different operator, `StringEqualsIfExists`, on `kms:EncryptionContext:anthropic:compartment_uuid`, and takes the compartment ID of each workspace that uses the key.